**`--change-scan-effort high`**

This option makes a change scan, the Claude Security plugin's scan of only a set of changes, more thorough. In your Claude Code request it takes the place of the scan effort:

```text
/claude-security scan my branch --change-scan-effort high
```

More agents read the change than they do at `high` scan effort. As a result, the scan runs longer and costs several times as much. The report also differs in content, because it lists vulnerabilities that are older than the change as well.